A message thread is a conversation that the Messages API keeps on the server, in beta with the `message-threads-2026-08-12` beta header. Threads are short-lived. A thread expires 5 minutes after its last request and is deleted no more than 1 hour after its last use. Message threads are available on the Claude API, Claude Platform on AWS, Claude Models on Google Cloud (Anthropic managed), and Claude in Microsoft Foundry.